**Inputs to `/analyze-fx-carry`**

`/analyze-fx-carry`, the FX carry trade command in the LSEG Financial Analytics Plugin, asks the user for three inputs. The currency pair is required, with USDJPY, EURUSD and AUDUSD given as examples. The target tenor, meaning the maturity at which the forward is priced, is optional and defaults to 3M. The valuation date is also optional and defaults to today. The command's front matter advertises the first two inputs through its argument hint:

```
argument-hint: "<currency pair e.g. USDJPY> [tenor e.g. 3M]"
```